**Q: I learned that an MCP upload request is `resultType: "upload_required"` with `uploads` at the top level. Is that still what my TypeScript server should send Claude?**

That is the earlier form. Claude accepts both, but the experimental `io.modelcontextprotocol/files` extension has since adopted `input_required`. Anthropic's sample, run with `@modelcontextprotocol/server` 2.4.0, answers the first call of an upload like this, with `url` a signed URL and `requestState` a string that Claude sends back on the second call:

```ts
return {
  resultType: "input_required",
  requestState,
  _meta: {
    "io.modelcontextprotocol/files": {
      uploads: [{ fileId: file.id, url, headers: { "Content-Type": file.mimeType }, credentials: "omit" }]
    }
  }
};
```

If the file carries inline `data`, the sample refuses instead, returning `resultType: "complete"`, `isError: true`, and a text message in `content`.